**My manager wants a short list of what we'd use Claude's text editor tool for before we build the integration. What goes on it?**

Four typical jobs make a good starting list for the text editor tool, which lets a supported model such as `claude-opus-5-6` view and modify files through the Messages API:

- **Debugging:** Claude finds and fixes bugs, from syntax errors up to logic issues.
- **Refactoring:** it makes targeted edits that improve structure, readability and performance.
- **Documentation:** it adds docstrings, comments or README files to a code base.
- **Tests:** it writes unit tests based on its analysis of the implementation.

These are examples rather than a complete list. In each case your application executes the file operations that Claude requests.